How many tenants can be given their own workspace when an application stores uploads in the Claude Files API? Without any special arrangement, an organization can create up to 1,000 workspaces. A product that expects, for example, 1,500 tenants, each with files isolated in a dedicated workspace, would go past that default. The route to a higher workspace count is to contact the organization's account team.